**Q: Reviewing a pull request for our desktop app. After starting Claude sign-in, it asks our server every few seconds whether the login has finished. Approve?**

Request changes. In Sign in with Claude (beta), a desktop, mobile or CLI app that waits for the result of a sign-in must not get that result from your back end, and polling your server is an example of exactly that. The risk is account takeover: someone else could sign in as your user. Polling is only one form of the problem, so swapping it for a different way of fetching the result from your back end doesn't fix it. Check your mobile and command-line clients for the same pattern.